**Anthropic PHP SDK 0.60.0: client and Google Cloud changes**

Version 0.60.0 of the Anthropic PHP SDK (2026-10-20) changed how the client treats server-sent events: it began yielding events whose event names it does not recognize. The release also updated the SDK's Google Cloud integration, which switched to the v1 endpoints and gained the organization endpoint.